Cited results drawn from S&P Global data sources can be assembled automatically from a question written in natural language. Once the user submits the query, the system handles the routing dynamically, across sources from Market Intelligence to Energy data, and generates the queries itself. This is how the Claude marketplace listing describes the working of the plugin S&P Global - Adaptive Retrieval.